A CMEK external key config owned by an organization has its own object type in the Claude API. Code that sends `GET /v1/organizations/external_keys/{external_key_id}`, the Get External Key request, should expect the response body to describe one of these configs from the caller's organization. The name of that response object is `ExternalKey`.